# Fillable and non-fillable forms compared: images, coordinates and checkboxes

FORMS.md, in the pdf skill of the research-agent demo (repository anthropics/claude-agent-sdk-demos), describes one workflow for PDFs with fillable fields and another for PDFs without them.

## The shared tool

Both workflows turn the document into pictures with the same command, which yields one PNG per page:

```
python scripts/convert_pdf_to_images.py <file.pdf> <output_directory>
```

## The differences

| | Fillable fields | Non-fillable fields |
|---|---|---|
| Why the images are examined | To determine the purpose of each field | To identify the fields and the areas where data is entered |
| Where positions come from | The `rect` values output by `extract_form_field_info.py` | Bounding boxes that Claude determines visually |
| How a checkbox is handled | It is set to its `checked_value` | Its small square is targeted with an entry bounding box |

Positions on a fillable form need a conversion. Each `rect` is [left, bottom, right, top] in PDF coordinates, where y=0 marks the bottom of the page, so FORMS.md says to convert those numbers to image coordinates when analyzing the PNG files.

Checkboxes on a non-fillable form need careful reading. Take the line "Are you a US citizen? Yes □  No □". The words "Yes" and "No" are labels, and the squares (□) are the actual checkboxes. In this line each square follows its label, but on other forms a square may come before it. The entry bounding box should cover only the small square and none of the label text.